Imani is a graduate student turning a lab's data-entry tool into a web app that colleagues can use. Nothing exists on Railway yet. She wonders whether a helper in Claude Code would only cover the first launch or would remain useful months later when the live app misbehaves.

According to its marketplace listing, the Railway plugin for Claude Code provides a comprehensive skill for the full Railway lifecycle. The listing describes that span as running from creating projects and provisioning databases to deploying code, configuring environments and debugging production issues. For Imani, the early stage might be the prompt "Create a new Postgres database for my project", and a later one might be "Check why my deployment is failing". Both go to Claude in natural language through the same plugin.